Grading of analyses in The Research Desk, a Claude Managed Agents workshop app, comes from the rubric file `prompts/analyze_rubric.md`. All analyses are run against it as `user.define_outcome`. The work being graded involves a financials extractor and a risk analyst, two sub-agent specialists. They are coordinated, through the multiagent feature, by the per-ticker analyst agent.